# How to troubleshoot a stuck project with the scientific-problem-selection skill

Troubleshooting stuck projects is one of four needs served by the scientific-problem-selection skill, the others being research problem selection, project ideation and strategic scientific decisions. The skill is an instruction file for Claude, located at `bio-research/skills/scientific-problem-selection/SKILL.md` in the bio-research plugin of Anthropic's `anthropics/knowledge-work-plugins` GitHub repository. These steps follow its "Troubleshoot a Problem" option.

**1. State the problem briefly.** The opening prompt is: "Tell me a short version of your problem (1-2 sentences or whatever is easy)."

**2. Read the summary.** Claude is told to note the context of the project in which the problem occurred, to rephrase the problem around its core essence, and to raise additional questions that seem important to discuss.

**3. Supply three details.** Brief answers are acceptable. Be ready to give the overall goal of the project if it has not come up before, an account of what exactly went wrong, and your current ideas for fixing it.

**4. Work through four modules.** The option lists them in this order:

- Skill 5, Decision Tree Navigation, plans decision points and moves between execution and strategic thinking.
- Skill 4, Parameter Strategy, fixes one parameter at a time and lets the others float.
- Skill 6, Adversity Response, frames problems as opportunities for growth.
- Skill 7, Problem Inversion, offers strategies for navigating around obstacles.

**5. Expect workarounds.** One standing rule applies to this option. In the skill's words: "Always include workarounds that might be useful whether or not the problem can be fixed easily."